Two buttons labeled **View setup guide** and **Go to chat** at `claude.ai/admin-settings/claude-tag` are a sign that the account currently signed in isn't able to set up Claude Tag, the product that brings Claude into Slack channels. An account that can do it, meaning an Owner of a Team or Enterprise organization, begins on that same page by clicking **Start setup**. When setup was already begun on a previous visit, the button to click is **Resume setup**.